Building an internal admin screen, Mei added buttons labeled 1, 2 and 3 under her table of Claude API telemetry destinations and planned to send those numbers to the server to move through the results.

Page numbers are the wrong input here. List Telemetry Destinations (`GET /v1/organizations/telemetry_destinations`, a beta organization endpoint) paginates with an opaque cursor, a string that the client passes back unchanged. Mei leaves out the `page` query parameter for the first request. Each response carries a `next_page` value, which she sends as `page` on the following request:

```bash
curl -G https://api.anthropic.com/v1/organizations/telemetry_destinations \
    --data-urlencode "page=$NEXT_PAGE" \
    -H 'anthropic-version: 2026-10-21' \
    -H "Authorization: Bearer $ANTHROPIC_API_KEY"
```

On the last page `next_page` is null, which tells her code to stop and to disable the "Next" button.